`real-world-examples.md` is a reference file in the plugin-settings skill of the plugin-dev toolkit, which is kept in the GitHub repository anthropics/claude-plugins-official. It gives a detailed analysis of how two production Claude Code plugins, multi-agent-swarm and ralph-loop, use the `.claude/plugin-name.local.md` settings pattern. Under that pattern, a plugin keeps a markdown file whose YAML frontmatter holds configuration values and whose markdown body holds free text, such as a task assignment for an agent or a prompt to repeat.